# Timeline: a black oxide bid becomes a quote line

This sequence follows the sample sourcing event `SRC-2026-10-14-PN-4471-B-BO` in the supplier-bid contract of Anthropic's claude-for-manufacturing plugin. The Example Hydraulics quote EH-RFQ-0912 needs black oxide on PN-4471-B Rev 2.

**2026-10-22, 09:14 (-04:00).** A bid from Example Finishing is received. It has two breaks (quoted quantities with prices): 50 pieces at $3.10 each and 200 at $2.20 each. Its `moq`, the minimum order quantity, is 50. The `supplier-quote-request` comparison flags any break whose quantity sits below the `moq`, and neither break does.

**2026-10-27, 10:05 (-04:00).** The buyer, Dana Whitfield, states a decision, and the skill writes a selection record that includes:

```yaml
decision: award
decided_by: "Dana Whitfield"
decided_at: 2026-10-27T10:05:00-04:00
triggered_by: { kind: quote, inquiry_ref: EH-RFQ-0912, line_no: 1, operation: "black oxide (OUTSIDE-FINISH)" }
```

**At the cost buildup.** The `quote-build` skill finds an award for this line's operation and takes the outside-processing price from the awarded break. It cites the supplier along with `bid_ref` (`SRC-2026-10-14-PN-4471-B-BO/VEND-5120/1`), `received_at`, `decided_by` and `decided_at`. The production lead time, "5 working days from receipt of parts", goes to the date check.

Two hypothetical quantities show the limits. A quote for 120 pieces would match neither 50 nor 200. `quote-build` would name that gap, compute nothing between $3.10 and $2.20, and ask the estimator which break applies. A quote for 30 pieces would also match no break, and it would fall below the minimum of 50, so the line would be flagged because the price does not buy that quantity.